**Confirming that a Claude Code mod gets prompt cache hits**

After you set a cache breakpoint in a mod's model request, you can verify it by comparing token counts across calls. A healthy pattern has two stages: the opening request stores tokens in the cache, and requests made later, before the entry's TTL (time to live) runs out, retrieve them. Both numbers come back on the result of `$.model.complete`, inside its `usage` object. Stored tokens are counted in `usage.cache_creation_input_tokens`. Retrieved tokens are counted in `usage.cache_read_input_tokens`.